Pet owners using a dog-boarding app occasionally get "report not found" at pickup time, and refreshing the page a moment later shows the report. The backend asks for the agent's files the instant it learns the agent has stopped working.

Timing explains the symptom. In Claude Managed Agents (beta), files the agent writes to `/mnt/session/outputs/` are captured by the Files API, but there is a brief indexing lag of roughly 1-3 seconds between the `session.status_idle` event and those files appearing in `files.list`. A listing made inside that window can come back empty even though the report was saved.

The remedy is to retry once or twice when the result is empty. The developer repeats the same list call, with `scope_id` set to the session ID and `betas: ["managed-agents-2026-04-01"]`, before showing the owner any error.